**A checked-in setting that stopped working**

Tomás committed a line to his team's repository settings to turn off attachments in Claude Code. After everyone updated, the line no longer had any effect, and he is trying to find out why.

The variable is `CLAUDE_CODE_DISABLE_ATTACHMENTS`, and Claude Code 2.1.290 changed where it can be set. A repository's `.claude/settings.json` can no longer set it, and neither can the repository's `.claude/settings.local.json`.

Three places still can: the shell, user settings and managed settings. Tomás can set the variable in his own shell or put it in his user settings. The team's other remaining route is managed settings. Moving the line from `.claude/settings.json` to `.claude/settings.local.json` would not help, because 2.1.290 closed both repository files to this variable.